**What makes the Claude OAuth revoke call come back as 400 `invalid_request`? Writing test cases.**

Most refusals from the Claude Platform OAuth (beta) revocation endpoint are HTTP 400 with a JSON body of `error` and `error_description`. Cover these `invalid_request` causes:

- None of `token`, `connection_id`, and `user_profile_id` was sent.
- More than one of them was sent; exactly one is allowed.
- An ID is malformed (connection IDs are `ocon_` IDs, user profile IDs are `uprof_` IDs).
- A credential is in the URL query string.
- The user profile has too many connections for one request.

The last case can be partial: the request might have ended some connections before refusing. End the rest by sending each `connection_id`.